An engineer at a podcast studio turns episode transcripts into show notes with Claude. Each transcript is a long text file full of quotation marks and line breaks. His workaround is a small helper script that reads the file, escapes the text and pastes it into a JSON request body, which he then sends with `curl`.

The `ant` CLI, Anthropic's command-line tool for the Claude API, has a built-in answer: the `@path` reference. Writing `@` followed by a file path tells `ant` to inline the contents of that file into a string field of the request. For a file named `transcript.txt`, the reference is `@transcript.txt`.

This suits the transcript job because the text stays in its own file and `ant` brings it into the request. The engineer no longer needs his read-and-paste step.